**Questions and answers: Medium effort on Claude Opus 5.5**

*What is Medium effort?*
Effort is a setting that affects how long a Claude model thinks. Medium is the default level for Claude Opus 5.5.

*What evidence does Anthropic give for starting there?*
Anthropic reported on November 12, 2026 that Opus 5.5 at Medium matched or beat Opus 5 at High on its coding and knowledge-work evaluations.

*Has anyone outside Anthropic seen the same thing?*
Factory, an early tester, did. Zimu Li, a Member of Technical Staff there, called Opus 5.5 "the first model we'd default to at medium effort." Li said that in Factory's testing it matched Opus 5 on high effort while using 20 to 25% fewer output tokens.

*What does a Medium-effort task look like?*
Anthropic ran a demo about a hypothetical retail company with slowing revenue growth. Opus 5.5, set to Medium, received a folder of material and a request to test leadership's four theories against the data. The prompt stated the goal and the final output and left the approach to Claude. It included no instruction to think hard and no guidance on which file matched which theory.

*When should effort go higher?*
Anthropic recommends High when Medium stalls. Higher settings think longer and cost more without always yielding better work.

*How can someone test this?*
Anthropic suggests taking a job usually spread over several requests, such as a variance analysis, a research memo, or a deck built from an existing doc. The user sends the files and a description of the finished result in a single message, keeps Medium effort, and compares the outcome with what other models usually deliver.